Analyzing data, building and exploring dashboards, and taking actions from inside Claude are possible through a ThoughtSpot connector. That connector is for Spotter, the company's AI analyst, listed in Claude's connectors directory. ThoughtSpot had bought Snowflake's inference API through Claude Marketplace, and its SVP Product Management, Francois Lopitaux, said in a September 23, 2026 Anthropic article: "we'd like to sell our agentic products through the marketplace ourselves so our customers can do exactly what we just did."